Before trying an assistant for staff notices, a school principal asks a simple question: will it send the message to everyone by itself? With the `draft-announcement` command in the partner-built Slack plugin (anthropics/knowledge-work-plugins), the answer is no. The command saves the announcement as a draft instead of posting it to the channel.

Its final step tells Claude to let the user know that the draft is ready in Slack and that they can review and send it from the Slack client. So after the principal approves a notice about parent-teacher evenings, Claude creates the draft and reports that it is waiting. The principal then opens Slack, reads the draft once more, and sends it personally whenever the timing suits.